**Porting from Python to Go: what's the auto-resume helper called?**

*Our Python service uses `BetaAutoResumeMiddleware` for Resumable Messages. I can't find that name in the Go SDK.*

The name changes by language. In Go it's `betaresumption.WithResumes()`. Each Anthropic SDK helper for this beta feature is passed when you create the client, along with a limit on the resuming requests per turn:

| Language | Helper |
|---|---|
| Go | `betaresumption.WithResumes()` |
| Python | `BetaAutoResumeMiddleware` |
| TypeScript | `betaAutoResumeMiddleware()` |
| C# | `BetaAutoResumeHandler` |
| Java | `BetaAutoResumeInterceptor` |
| Rust | `beta_max_resumes()` |

With the helper in place, the SDK continues paused turns for you. In Go, send the requests through `client.Beta.Messages`. The API bills every request that the helper makes.